**For legal AI whose output has to survive a courtroom, where does Thomson Reuters see the next frontier?**

Joel Hron, CTO of Thomson Reuters, located it in three model capabilities: longer-horizon work, better context management, and tool calling that stays dependable across the chain of tasks an agent runs. Anthropic's July 8, 2026 article on the company said these are the directions that models like Claude Fable 5 are being built around. It reported that Hron saw them as the frontier worth pushing on next for work that ultimately has to hold up in court. The article gave its reasoning in one line: "professional AI has to work in environments where being almost right is not good enough."